**To save effort, I planned to send only the tool output as a fresh message once my function returns. Is that enough for the Claude API to carry on?**

No, the follow-up request carries more than the output. After your application runs the client tools that Claude asked for, the new request contains three parts:

1. The original messages.
2. The assistant's response, the one holding the `tool_use` blocks that requested the tools.
3. A user message containing your `tool_result` blocks, which hold the tools' outputs.

The middle part is easy to drop by accident, so check that your code appends it. Note also the role in the third part: `tool_result` blocks travel in a user message. If the reply again has `stop_reason: "tool_use"`, run the tools and build the next request the same way.